**We're putting a company LLM gateway in front of our self-hosted Claude Managed Agents server. What do I need to find out about it before I touch any settings?**

Find out which requests the gateway accepts and how it takes credentials, because that decides the configuration. A model gateway is a service you run that sits between the server and the model. There are four cases:

- Claude API requests with one long-lived credential: keep the default provider, `anthropic`.
- Claude API requests with short-lived tokens, a credential in another header, or the gateway's own model IDs: `inference.provider: gateway` with `inference.gateway.format: anthropic-messages`.
- Amazon Bedrock's InvokeModel format: `gateway` with `bedrock-invoke`.
- The `rawPredict` format of Claude Models on Google Cloud (Google managed): `gateway` with `vertex-raw-predict`.

Only the first case leaves `inference.provider` at its default.